**Code execution tool versions on Claude Haiku 5.5**

The code execution tool comes in dated versions, and Claude Haiku 5.5 accepts `code_execution_20250825` along with any later one. The older `code_execution_20250522`, which is Python-only, falls outside that range. An integration migrating from Claude Haiku 3.5 or Claude Haiku 3 that still declares it should upgrade:

```text
from: code_execution_20250522   (Python-only)
to:   code_execution_20250825   (or a later version)
```